**I'm new to administering Claude. We've switched on Claude in Chrome for the company. How does it actually get onto people's browsers?**

Enabling Claude in Chrome for a Team or Enterprise organization makes the extension available, but each browser still needs it installed. You have two routes. With self-service, users install the extension themselves from the Chrome Web Store. With managed deployment, you push it to specific users or groups through the Chrome management tools you already run, meaning the Google Workspace admin console or MDM. If you're on an Enterprise plan, note that users aren't automatically notified when you enable the extension, so you may want to announce it through your internal channels.